"project_data" is one value of the `surface` field on `design_project_viewed`, a retired Compliance API activity that can still appear for past reads of Claude Design projects. It means the project's full contents were read or made readable, and it covers two cases. One is a direct data read, which also includes the project's conversations when the reader's access extends to them. The other is a render-token request, which exposes the project's files for the token's lifetime. The activity does not distinguish between the two.